**Worked example: creating and then revising the Linear assistant**

A developer is running the Linear × Claude Managed Agents quickstart, found in `managed-agents/linear` of anthropics/claude-quickstarts. It lets a Claude Managed Agent, an agent that Anthropic runs, reply in Linear issues. The agent and its environment are defined as files, and the `ant` CLI turns them into resources.

*Creation.* The developer runs:

```bash
ant apply agents environments
```

The command reads two files. One is `agents/linear-assistant.md`, which defines the agent: its frontmatter is the configuration and its prose is the system prompt. The other is `environments/linear-assistant.yaml`, which defines the environment. A plan appears, the developer approves it, and both resources are created. Their IDs are written to the lockfile, `claude-lock.json`.

*Lookup.* The bridge gets the two IDs through `src/resources.ts`, which reads them from `claude-lock.json`. Had the lockfile lacked an entry for one of them, the code would have fallen back to `CLAUDE_*_ID`.

*Revision.* Later the developer wants different instructions. Because the system prompt is the prose of `agents/linear-assistant.md`, the developer rewrites that prose and runs the command with no arguments:

```bash
ant apply
```

In this bare form, `ant apply` reconciles every file tracked by the lockfile. The outcome is a new version of the same agent. A change to the agent's model or tools follows the same two steps of editing the file and running a bare `ant apply`.